**`cosign verify` for a Claude Enterprise MCP tunnel release**

`cosign verify` checks an artifact's signature, and `cosign verify-attestation --type slsaprovenance1` checks its provenance. With cosign 3 or later, both commands run in bash or zsh against the tunnel's Helm chart and its two images. The placeholders take the digests from the MCP tunnel releases page.

```bash
(
  set -- \
    --certificate-identity-regexp '^https://github\.com/anthropics/(mcp-gateway|tunnel)/\.github/workflows/publish\.yml@refs/heads/main$' \
    --certificate-oidc-issuer https://token.actions.githubusercontent.com
  for REF in \
    us-docker.pkg.dev/anthropic-public-registry/charts/tunnel@<chart-digest> \
    us-docker.pkg.dev/anthropic-public-registry/images/tunnel-gateway@<gateway-digest> \
    us-docker.pkg.dev/anthropic-public-registry/images/tunnel-client@<client-digest>
  do
    cosign verify "$@" "$REF" > /dev/null &&
      cosign verify-attestation --type slsaprovenance1 "$@" "$REF" > /dev/null &&
      echo "Verified $REF" || exit 1
  done
)
```